A platform engineer reviewing a colleague's Python agent cannot tell which configuration files it reads at startup. The repository has instructions, shortcuts and scripts, and each laptop has personal settings too. He wants the code to state what gets picked up.

In the Claude Agent SDK, the `setting_sources` option of `ClaudeAgentOptions` makes that choice. It controls which filesystem settings are loaded, including slash commands (prompt shortcuts), `CLAUDE.md` (persistent instructions), subagents and hooks. It should be set explicitly:

```python
from claude_agent_sdk import ClaudeAgentOptions

options = ClaudeAgentOptions(
    model="claude-opus-5-5",
    cwd="chief_of_staff_agent",
    setting_sources=["project"],
)
```

With `["project"]`, only this project's `.claude/` directory is loaded. Leaving the option out is not neutral: since claude-agent-sdk 0.2, an unset value loads every source, including personal `~/.claude` settings. Hooks kept in `.claude/settings.local.json` need `"local"` added to the list.